# Decision Guide: Demand Letters and Subpoenas in litigation-legal

The Litigation Counsel Plugin (`litigation-legal`) in Anthropic's anthropics/claude-for-legal repository handles demand letters and subpoenas with four commands. The choice depends on whether the document is going out or coming in.

**You are sending a demand letter.** Use two commands in order.

```
/litigation-legal:demand-intake [title]
/litigation-legal:demand-draft [slug]
```

The first gathers context before any drafting starts. It covers payment, breach, cease-and-desist, employment separation and preservation letters. The second drafts the letter from that intake. Along the way it runs an FRE 408 / privilege gate, outputs a `.docx`, and writes a post-send checklist.

**You have received a demand letter.** Point the inbound triage command at the document.

```
/litigation-legal:demand-received [path]
```

It analyzes the options, cross-checks the letter against the portfolio of matters, and hands off to matter intake or demand intake.

**You have received a subpoena.** A separate command applies.

```
/litigation-legal:subpoena-triage [path]
```

It classifies the subpoena, examines scope, burden and privilege, and produces an objections framework and a compliance plan.

**What holds on every branch.** According to the plugin's README, citations carry a tag for their source, which tells you which ones came from a research tool and which ones need checking. Privilege markers are applied conservatively "so nothing waives by accident." Consequential actions, meaning filing, sending and executing, sit behind explicit confirmation. A drafted demand letter therefore does not go out until you confirm it.